MyGeotab MCP is a Claude marketplace plugin for fleet data in MyGeotab, and several of its tools are named for vehicles, devices, faults and compliance. These include `DecodeVins`, `DismissFaults`, `GetDevicesInformation`, `GetPostedRoadSpeedsForDevice`, `GetHosRuleSets`, `EmissionEnrollDevices` and `GetEmissionComplianceDeadline`. The listing gives the names without a description of each tool.